# Worked Example: Tracing One Request Through the Claude in Office Bootstrap Server

Following a single call shows how the Python reference bootstrap server for Claude in Office reaches its answer. The server is a minimal FastAPI implementation of the `/bootstrap` endpoint, kept in Anthropic's anthropics/financial-services repository in the folder `claude-for-msft-365-install/examples/python-bootstrap`.

Suppose the server is running locally and the shell variable `TOKEN` holds a fake development token. The test request goes to `http://127.0.0.1:8080/bootstrap` with two headers:

```bash
curl -H "Authorization: Bearer $TOKEN" \
     -H "X-Claude-User-Agent: claude-word/1.0.0" \
     http://127.0.0.1:8080/bootstrap
```

**The token.** The bearer token is validated. Against a real tenant, this is the caller's Entra ID token.

**The groups.** Group membership comes from the token's `groups` claim. An organization whose tenant does not emit that claim swaps the `groups = ...` line in `app.py` for a lookup against its internal directory.

**The host.** The Office host, meaning the application making the call, is parsed from `X-Claude-User-Agent`. Here curl supplies the header with the value `claude-word/1.0.0`; in normal use the add-in sends it. Rules can be scoped to a host with `"app": "word" | "excel" | "powerpoint"`.

**The rule.** The access table is `RULES` in `config.py`, a simple role-based access control (RBAC) table in which the first matching rule wins. If two rules fit this caller, the earlier one applies. If none of the specific rules fits, the rule at the bottom with an empty `when: {}` acts as the default.

**The response.** The server returns the `skills` and `mcp_servers` for that employee, as chosen by the winning rule.